**Q: Can I take tools away from a Claude Managed Agents session that already exists, or must I start over?**

You can tighten it in place. Claude Managed Agents (beta) lets you update the tools of an existing session, which is the route to use because updating the agent itself only reaches new sessions.

Two conditions apply. First, the session has to be `idle` when you make the update. Second, what you send replaces the session's complete `tools` array (`Tools` in C# and Go), so include every entry that should remain. For example, to turn off `bash` in a session that also uses the custom tool `lookup_order`, send the built-in toolset entry with `bash` disabled together with the `lookup_order` entry.